A history screen in an accounting firm's approvals app has a column for "cap and spend so far." It is filled for most open asks for more Claude budget and blank for every decided one.

That pattern is how the Spend Limits API for Claude Enterprise behaves. A spend limit increase request is a member's ask for a higher limit. While its status is `pending`, it normally carries a live `spend_summary` showing the member's current effective spend limit and period-to-date spend, so an admin has context while deciding. Once the request is `approved` or `denied`, `spend_summary` is `null`.

A `pending` request can have a `null` summary too, if it could not be computed, so the review view needs a fallback for that case. To show the numbers in its history, the app has to save the summary itself while the request is still pending.